`Shift+Tab` cycles permission modes in Claude Code. It moves through `default`, which the mode indicator labels Manual, and `acceptEdits`, and then through `plan`, `bypassPermissions`, and `auto` where those are available. Certain prompts change its meaning. At the plan approval prompt, `Shift+Tab` approves the plan. On a file permission prompt, it closes an open comment field. If no field is open, it selects the option that allows the action for the rest of the session, as long as the prompt offers that option.